**Prefer to watch how two Claude models share a job?**

Some developers would sooner see a multimodel design explained than read benchmark tables about it. Anthropic measured a second model in two shapes, an advisor and an orchestrator, and both are walked through in one webinar. That session is called "Building on the Claude Platform", and its address is anthropic.com/webinars/building-on-the-claude-platform-claude-fable-5-and-model-orchestration-patterns. It suits anyone weighing whether a Claude API workload should involve more than one model.